A data manager spots blank fields and an odd value in a trial database and wonders what the protocol should say about catching and fixing such things. The example text in Section 10.1.8 of the NIH/FDA clinical trial protocol template, bundled with Anthropic's clinical-trial-protocol skill, offers wording to customize. In it, each clinical site performs internal quality management of study conduct, data and biological specimen collection, documentation and completion, and an individualized quality management plan is developed to describe that site's approach. Quality control (QC) procedures begin with the data entry system, and data QC checks are generated to run on the database. Any missing data or data anomalies are communicated to the site or sites for clarification or resolution, so under this wording her findings would go back to the site.